**How can I tell from Terraform whether my Anthropic telemetry destination is still getting deliveries?**

Look at the `state` attribute of the `anthropic_beta_telemetry_destination` resource, which represents an OpenTelemetry destination in the Anthropic Terraform provider (a public beta). `state` shows whether the destination receives deliveries, through two nested attributes named `enabled` and `disabled`. All three are read-only, so you can inspect them but not set them, and Terraform does not change `state`.

If the API has disabled a destination, turn it back on in the Console or through the API. Running `terraform apply -replace` also produces an enabled destination, but the old one is deleted first, which means export stops if the API refuses the new one.